**Questions and answers on the catalyst-calendar skill and positioning**

*What is the skill for?*
`catalyst-calendar` belongs to the equity-research vertical plugin in Anthropic's GitHub repository anthropics/financial-services. It builds and maintains a calendar of upcoming catalysts, which are events that could move a stock, across an analyst's coverage universe. Earnings dates, conferences, product launches, regulatory decisions and macro events all appear on it. The description says that it "Helps prioritize attention and position ahead of events."

*Where does positioning come in?*
The weekly preview ends with a part called Position Implications. It covers three things: events that could move specific positions, any pre-positioning that is recommended, and risk management ahead of binary events, which are events with two possible outcomes.

*Why does the skill care about conference attendance lists?*
It regards them as valuable because they reveal two groups of companies, those that are presenting and those that are conspicuously absent.

*How are repeating events handled?*
For recurring catalysts such as monthly industry data, the skill says to build a template and auto-populate it.

*Does a pre-positioning note amount to investment advice?*
The repository's README says that nothing in the repository constitutes investment, legal, tax or accounting advice. It states that the agents draft analyst work product for review by a qualified professional, that they do not make investment recommendations or execute transactions, and that every output is staged for human sign-off.